# Troubleshooting surprising records in the Compliance API activity feed

These entries cover results from `GET /v1/compliance/activities` that look wrong but match how the feed works.

**A filter for `age_verified` returns only old activities.**
The type meant that a user's age was verified, and it is retired. The feed has stopped recording age verifications, though it continues to return `age_verified` activities recorded earlier. The filter is not broken.

**An `admin_request_resolved` activity exists, but the member looks unchanged.**
This type records that a member's request for admin action, such as asking for the Developer role, was approved or dismissed. It is written whether or not the decision altered anything else about the member.

**`requester_user_id` or `requested_role` is missing on a resolved request.**
Both are optional. `requester_user_id` names the member who filed the request and stays unset for request types filed by no member account. `requested_role` holds the role the member asked for, which applies when the request was for a role.

**One checklist step has several `admin_setup_checklist_step_delegated` activities.**
Each one records that a step of the Claude Enterprise admin setup checklist, such as `enable_sso` or `verify_domain` in the `step` field, was delegated to a teammate. The teammate is either an organization member or an email address that has not joined yet. A new delegation replaces any earlier delegation of the same step, so the records do not describe parallel assignments.

**`anonymous_mobile_login_attempted` is being counted as a successful login.**
The activity records that an anonymous mobile login was attempted. Label it as an attempt in reports.